**Typing an emoji without leaving the keyboard**

Bea writes community announcements with Claude Code and used to copy emoji from a browser tab into her prompts. Her teammate Jonas has the opposite wish: he often types words between colons and wants them left alone.

One feature concerns both of them. Claude Code 2.1.217 (July 21, 2026) added emoji shortcode autocomplete in the prompt input. A shortcode is an emoji's name written between colons. Typing `:heart:` inserts ❤️, and typing a partial one such as `:hea` brings up suggestions, which helps Bea when she cannot recall the full name.

Jonas can switch the behavior off, because the `emojiCompletionEnabled` setting disables the autocomplete.